**Scheduled deployments in Claude Managed Agents**

A session in Managed Agents (a beta feature of Claude Platform) can be started by a clock instead of by application code. The resource that does this is the scheduled deployment. A deployment has an ID beginning with `depl_`, and it runs an agent on a recurring cron schedule. Each time the schedule fires, a session is created.

Two endpoints define a deployment. `POST /v1/deployments`, the CreateDeployment operation, makes a new one. `POST /v1/deployments/{deployment_id}`, the UpdateDeployment operation, changes the configuration of one that already exists. Both use the `POST` method, and the deployment ID in the path is what distinguishes an update from a creation. Like the other deployment calls, they need the header `anthropic-beta: managed-agents-2026-04-01`, which the SDK adds automatically for `client.beta.deployments.*` methods.

A deployment also leaves a trail. Every trigger attempt writes a `deployment_run` record whose ID begins with `drun_`. Scheduled firings write one, and so do manual triggers. The record holds one of two outcomes: the `session_id` of the session that was created, or an `error.type` when the attempt failed.

The history of a deployment is read with ListDeploymentRuns:

```
GET /v1/deployment_runs?deployment_id=...
```

The response is paginated. Adding `has_error=true` to the query narrows it to the failed attempts.

The two prefixes are worth keeping apart when reading logs. A `depl_` ID names the standing schedule, and there is one per deployment. A `drun_` ID names a single attempt, and a new one appears with each trigger.